**Worked example: auditing a ten-sheet financial model in Shortcut**

Shortcut, the AI spreadsheet tool from Fundamental Research Labs, runs on Claude in a multi-agent architecture, meaning that several Claude agents share one job. Suppose an analyst asks Shortcut to audit a financial model with ten sheets. Anthropic's case study calls tasks like this deceptively complex for AI agents: a single model can contain hundreds of thousands of related cells, the scaffolding typically afforded to coding agents is missing, and an audit requires both accuracy and a grasp of how the sheets relate.

1. **Parallel exploration.** Shortcut spins off Claude sub-agents, helper agents that each take part of the work, to explore the sheets in parallel, similar to how Claude Code operates. Ten sheets might mean six to ten agents at once, and the architecture can run 10+ simultaneously. Each one analyzes a different tab for errors, structural issues, and missing data.
2. **Reporting back.** The sub-agents gather context and pass their findings to a main agent.
3. **Planning mode.** Before any changes are executed, Claude reviews the workbook, identifies issues, and asks the analyst clarifying questions.
4. **Approval.** Execution follows once the plan is approved.
5. **Handoff.** A fresh Claude agent receives the execution work, which keeps the execution context clean and focused.

Auditing and error detection are two parts of the spreadsheet work that the case study lists, alongside extracting data from documents and creating formulas across interconnected cells. Shortcut's users reported saving multiple hours per day on tasks such as formula auditing, data extraction, and financial model buildouts.